**What the tool runner replaces**

The tool runner is Claude Platform's alternative to coding an agent loop yourself. The loop in question sends a request to Claude, runs each tool that the response calls, and returns the results with the response's thinking blocks (Claude's reasoning) left unchanged, repeating until no more tools are requested. A developer whose agent thinks between tool calls can let the tool runner run that same cycle.